**Controlling spend on Claude in Slack channels**

Member caps will not limit what a team spends by tagging @Claude in a Slack channel, because that usage is charged to the organization and not to anyone's seat. Control comes from separate limits, set for the whole organization and per channel, and admins are alerted at 75% and again at 95%. These are the spend controls of Claude Tag, in beta on the Team and Enterprise plans. They concern channel usage; activity in direct messages and the assistant panel is counted against the member's seat instead.